**Q: Am I right that `ai-citation-evidence-scoring` in the SEO Toolkit & AI Visibility - Automations.app plugin checks whether the sources an AI answer cites really back up what it says?**

You are. The plugin's Claude marketplace listing describes `ai-citation-evidence-scoring` as evaluating whether observed AI answer citations support actual claims. It takes two kinds of input. One is the answers themselves, as dated screenshots or transcripts. The other is the referenced public sources, meaning the material those answers cited. With both supplied, the skill has the claims and the cited evidence to assess. Note the word "observed": the skill concerns citations seen in real AI answers.